**Entra error `AADSTS50011`**

`AADSTS50011` is a Microsoft Entra error that can appear at sign-in to the Microsoft 365 connector in Claude Desktop (Claude for Government). It points to a redirect URI problem in the Entra app registration: the URI is missing, was entered with a different value, or was added under the **Web** platform instead of **Mobile and desktop applications**. The error message names the URI that Claude Desktop sent. Compare that URI with what is registered, then add or correct it under **Mobile and desktop applications**.